In a used-guitar shop's chat assistant, buyers write things like "the darker one", and the app pastes all previous photos into every new message to keep things straight. Two habits on the Claude API make that workaround unnecessary.

First, a short text label such as `Image 1:` or `Image 2:` before each image gives it a name that the prompt and later turns can use. Second, new photos go into later `user` turns in the same labeled form. Claude has access to every image from earlier turns, so the new turn's content carries only what is new. A follow-up message in Python:

```python
{
    "role": "user",
    "content": [
        {"type": "text", "text": "Image 3:"},
        {"type": "image", "source": {"type": "base64", "media_type": "image/png", "data": image3_data}},
        {"type": "text", "text": "Is this finish closer to Image 1 or Image 2?"},
    ],
}
```

Each request still resends the full conversation history, which is where the earlier images remain.